**Q: How does the On-Call Kit check that Claude's diagnoses are reliable before a team depends on them?**

Anthropic's On-Call Kit uses two checks. The first is the holdout, a past incident deliberately kept out of playbook drafting. Since the playbooks were never built from it, it serves as an unseen test in the Validate phase of setup.

The second is the shadow period, a trial phase. Claude posts its diagnoses to a review channel while humans handle incidents exactly as before. It goes live only after its answers prove reliable. So holdouts test the playbooks against past incidents they weren't drafted from, and the shadow period tests Claude alongside the team's normal incident handling.